The `CLAUDE.md` guide of the Anthropic SDK for Python tells contributors, human or AI, to write no comment by default. Given the choice between a comment and a clearer name, the guide prefers the name. For the cases where a comment is needed, it sets a size and a purpose: a line or two, stating a non-obvious why.